Suppose a sales email arrives and your TypeScript service needs the sender's name, address, plan of interest and whether a demo was requested. Three strings and a boolean describe that record in Zod. With the Claude TypeScript SDK, one `parse` call sends the email and the schema together and hands back a typed object. The capability at work is JSON outputs, one of the two structured outputs features.

```typescript
import { z } from "zod";
import { zodOutputFormat } from "@anthropic-ai/sdk/helpers/zod";

const ContactInfoSchema = z.object({
  name: z.string(),
  email: z.string(),
  plan_interest: z.string(),
  demo_requested: z.boolean()
});

const client = new Anthropic();
const response = await client.messages.parse({
  model: "claude-opus-5-6",
  max_tokens: 1024,
  messages: [{ role: "user", content: "Extract the details: Ana Ruiz (ana@example.com) asks about Enterprise and wants a demo." }],
  output_config: { format: zodOutputFormat(ContactInfoSchema) }
});

console.log(response.parsed_output);
```